**Q: How does Anthropic deal with GDPR? Is there a short version of its position?**

Anthropic's stated answer, when asked about GDPR and related issues, is that it treats data privacy and security holistically. It assesses privacy laws and regulations from around the world, and it looks at them together with the needs of its customers. The position is therefore framed around privacy regulation worldwide, with customer needs forming part of the same assessment.

For the specifics of how personal data is handled, Anthropic points to its Privacy Policy, its Data Processing Addendum and its Help Center articles. Those materials are the place to look once you need more than the overall approach.